Halfway through cleaning a dataset, Beatriz finds that Claude can no longer run her scripts. Each attempt is refused with a message containing `Sandbox is required`, and asking Claude to try again changes nothing.

The refusal comes from Claude Code. Bash sandboxing, which confines Claude's shell commands to permitted folders and hosts, has failed in a session that requires it, for example one where the `sandbox.failIfUnavailable` setting is on. The useful part is further along in the error message. Beatriz looks for either `but failed to initialize:` or `stopped being available in this session:` and reads the reason that follows the phrase. She fixes that reason first and restarts Claude Code afterward.